**Avoiding lockouts before migrating personal accounts to Claude Enterprise**

People whose personal Claude accounts are migrated into an Enterprise workspace need a way to sign in afterward. Enforced single sign-on (SSO) together with active provisioning, through JIT or SCIM, gives them that path. For this reason Claude Enterprise makes both conditions prerequisites for domain claiming, along with completed DNS verification of the domain and a restriction on organization creation for that domain. An organization that has set up SSO without enforcing it does not yet qualify, and every one of the four items must be in place.